A secondhand vinyl shop wants its stock list cleaned up by an agent, and the owner's only standard is "The data looks good." The developer wonders whether to pass that line along or to send no standard at all.

With outcomes in Claude Managed Agents (beta), sending nothing is ruled out, because the rubric is required. A rubric is a markdown document that describes scoring criterion by criterion. The owner's line is also a poor fit. A grader scores each criterion independently, so vague wording produces noisy evaluations. Each criterion should be explicit and gradeable:

```markdown
# Stock List Rubric
- The CSV contains a price column with numeric values
- Every row names an artist and an album title
```

A grader can check either line against the file and mark it passed or failed.